**Final result of an async tool call**

The final result ends an async tool call on the Claude API. An async call is a custom tool call that was first answered with `"status": "running"` and then receives later `tool_result` blocks under the same `tool_use_id`. After the final one has been sent, the application sends no further results for that call. If the tool emits more output afterward, the application discards it.